**Briefing: Tasklet's team, growth and plans**

**Subject.** Tasklet is a startup offering cloud agents for business automation, built on Claude. The figures here are those reported in Anthropic's customer case study.

**Speed to market.** The first code was written in June 2025, when the team began Tasklet from scratch. Paying customers followed by July 2025, and the public launch came by October 2025.

**Revenue.** Within five months of launch, Tasklet had passed $2.5M in annual recurring revenue (ARR). Month-over-month revenue growth stood at 160%.

**Engineering.** The team had five engineers and used Claude Code for all internal development. It shipped production code 4+ times per day, and major architectural releases had gone out roughly every three weeks since launch. CEO Andrew Lee said, "It's amazing what we can do with five engineers and Claude Code."

**Roadmap.** Tasklet's plans rested on the same bet that started the company, namely that every model improvement from Anthropic makes the product better without a rewrite. Three items were listed as near-term work:

- team workspaces
- shared agents
- faster and cheaper computer use, the capability by which Claude operates a browser when a service has no API

**Longer-term vision.** Lee's name for the longer-term goal was the "Cloud Agent OS." He meant a primary workspace in which business users consume other software through agents and no longer switch between interfaces.